Four prompts ago, Elena's analysis script worked. Since then she has steered Claude Code down an approach that broke it, and she is about to undo the edits by hand from memory.

Two Claude Code commands help here. `/diff` opens an interactive viewer of uncommitted changes and per-turn diffs, so Elena can inspect what each turn of the conversation altered and find where things went wrong.

`/rewind` then takes her back to an earlier checkpoint. It can roll back the conversation, the code, or both. Restoring only the code keeps the discussion of what failed, while rewinding both returns her to the earlier point entirely. Pressing Esc twice also opens the rewind/checkpoint menu, though shortcuts vary slightly by terminal and IDE.